The Files API rate limit on Claude Platform is a single per-organization limit shared by five operations: upload, list, retrieve, download, and delete. None of these operations has an allowance to itself, so a request of any of the five types counts toward the same total. The limit is separate from the Messages API limits, which cover requests per minute, input tokens per minute, and output tokens per minute.